Adding `-v` to `docker compose down --remove-orphans` deletes the database of the self-hosted Claude Managed Agents Compose stack, and a following `docker volume rm` removes the session volumes. Together they permanently erase agents, sessions and session files:

```bash
docker compose down --remove-orphans -v
docker volume rm $(docker volume ls -q --filter label=cma-server.project=cma-server)
```

If you chose your own Compose project name, export it as `COMPOSE_PROJECT_NAME` and put it in place of `cma-server` after `project=`. Skipping either change can destroy data that belongs to a different stack.